**No backup and no `data/`: ownership, order and token cleanup**

Mode `0700`, owner `65532` and group `65532` are the settings for a fresh `data/` directory when a Docker Compose MCP tunnel in Claude Enterprise lost it and has no current backup. The command is `sudo install -d -m 0700 -o 65532 -g 65532 data`. The stack stays stopped while the connect token is stored again, and the certificates are returned next. Both containers are then recreated, a step skipped if the switch to a setup-added certificate authority handled it. A replaced connect token is revoked by an Owner. Together these steps form the rebuild without a backup.